Writing a runbook for an architectural-rendering quote tool, a site reliability engineer has two empty cells: how long a restart lets active work finish, and how chatty the logs are. Neither value appears in the configuration of the team's MCP tunnel proxy, which forwards requests to upstream MCP servers for MCP tunnels on Claude Platform (research preview).

Unset fields take their defaults. `shutdown_timeout`, the time the proxy waits for in-flight requests during graceful shutdown, is `30s`. `log_level`, the logging verbosity, is `info`; the alternatives are `debug`, `warn` and `error`. Written out explicitly, the defaults look like this:

```yaml
shutdown_timeout: 30s
log_level: info
```

If quote requests tend to outlast 30 seconds, she can raise the first value. Both fields go in `/etc/mcp-gateway/config.yaml` on Compose, or under `gateway.config.*` on Helm.